Signing in with Claude, a feature of Claude Platform OAuth (beta), lets people sign up for and log in to a product with their Claude account. To support it, a developer sets up the OAuth app, the product's registration with Anthropic, for sign-in. The developer then lets people sign up from the developer's connector or sign in from the product. Publishing the app for review is the step for opening it to any Claude user.